**Deleting or archiving a `wag` credential does not stop an agent**

A `wag` credential and its vault support workload authorization grants (beta) in self-hosted Claude Managed Agents. Deleting or archiving either one is the wrong way to end an agent's access. Sessions that are running go on calling the MCP server, using another credential or no credential. When stopping access, leave the credential and the vault in place.